Two developers at a farming cooperative are building a generator for long crop-rotation handbooks. One experiments directly against the Claude API, and the other will deploy on Microsoft Foundry. Both want long answers to continue after a cutoff, and both ask how to authenticate.

The feature is Resumable Messages, in beta (header `resumption-2026-10-08`) on the Claude API and on Microsoft Foundry, among other cloud platforms. It pauses a long turn and returns a resumption token that a later request uses to continue. On the Claude API, the first developer can sign in interactively with the CLI and take the access token for requests from that sign-in. Other credentials work there too. The second developer uses the cloud platform's own credentials and should read the feature's cloud platform rules before starting, because some of them prevent a lost resumption token or a higher cost. These points hold even when the SDK resumes automatically.